Whether Claude Desktop must stay open for a Claude Cowork web task started on web or mobile depends on the browser chosen as the default. The app can be closed if tasks go straight to the Claude in Chrome extension, though a connection between the session and a desktop is still required. The app must be both open and online if tasks go to the built-in browser, because that browser lives in the app. The choice between the two is made under "Preferred browser" in Settings > Cowork.